Before linking her accounts, the co-owner of a specialty tea business asks what a growth report would take from each one.

Anthropic's growth-pulse skill, in the Small Business plugin, assigns each tool specific metrics. Its data sources include:

- **HubSpot:** deals by stage, new contacts, lead source, win rate, cycle time and stalled deals.
- **PayPal, Stripe and Square:** revenue trend, transaction counts and refunds.
- **Shopify:** orders, SKU-level revenue (revenue per individual product item) and repeat purchase rate.
- **QuickBooks:** realized revenue, described as "the number the books agree with."
- **Mailchimp:** campaign, e-commerce and audience-growth analytics, with revenue attribution on campaigns.
- **Gmail or Microsoft 365:** inbound inquiry volume and response times.
- **Public reviews:** recent ratings and review text, gathered via web research.

She does not need all of them, because the skill pulls from whatever is connected and tells Claude to record a missing tool and continue.